**When the main model doesn't support the chosen advisor**

Suppose a Claude Code conversation is under way and the user wants an advisor, the consulting model of the deprecated advisor tool, that the session's main model doesn't support. The fix is to change the main model to a compatible one. Because this change comes partway through a conversation, a second step ensures that the advisor takes effect: either `/clear` or `/compact`. The change of main model itself is made with `/model`.

```
/model
/clear
```